**My MCP server is set to `alwaysLoad`, but one tool on it says the opposite in its own metadata. Does the tool's setting win?**

It does, from Claude Code 2.1.285 onward. A tool that sets its own `_meta['anthropic/alwaysLoad']` to false stays deferred, even though its server is set to `alwaysLoad`. The rule covers servers supplied through `--mcp-config`, Agent SDK servers and plugin servers. In practice, the server-level `alwaysLoad` setting on those servers doesn't override a tool that has explicitly opted out through that `_meta` key.